**When Something Is Absent from a Claude Managed Agents Stream**

An SSE connection to a Claude Managed Agents session (beta) is bounded in time, in thread and in content. Most cases of a missing event trace back to one of those bounds, and each has a different remedy.

The bound in time is the moment of connection. A client that posts a message and only then opens the stream never sees, on that stream, the events emitted in between, including fast status transitions. Those events remain readable through the session's event list, `GET /v1/sessions/{id}/events`.

The bound in thread applies to live previews, the `event_start` and `event_delta` events that show text during generation. A connection previews only the thread that it reads. Activity on another thread is never previewed there, so a turn that ran elsewhere can leave buffered events with no previews around them. A connection that never opted in with `event_deltas[]` shows the same symptom, so check the opt-in as well. To locate the turn, list the threads with `GET /v1/sessions/{sid}/threads`. Thread endpoints are beta-gated: without the managed-agents beta header they don't exist, which is one cause of a 404 on a stream URL.

The bound in content also concerns previews. They carry assistant text and nothing from tools: tool use, tool results and MCP results are never previewed on any connection. An interface should not wait for an `event_start` announcing a tool call, and no `event_deltas` value enables one.